An events coordinator, Dele, is planning a company quiz night on Zoom. He asks his developer whether an app can decide what the meeting's video area looks like, or whether they are stuck with Zoom's default view.

The Immersive Experiences guide in the Zoom plugin for Claude, kept in Anthropic's `knowledge-work-plugins` repository, says an app can. According to the guide, the Zoom Layers API lets an app take over the meeting's video display to create custom layouts that replace the standard gallery view. It lists podcast formats, talk shows, classrooms, game shows and branded meeting experiences as examples.

Dele's quiz matches the game show pattern, which the guide describes as custom positions with animated overlays. His developer would build it with the Layers API methods `drawParticipant`, `drawImage` and `drawWebView`.